`Error: stream-json input carried over 256M characters with no newline` is a Claude Code message from `claude -p --input-format stream-json` runs. It means the program feeding stdin sent more than 268,435,456 characters without a newline, a budget the message abbreviates as `256M`. Claude Code writes the error to stderr and exits with code 1 instead of buffering further input. One message larger than the budget trips the same check. Versions before v2.1.257 had no such limit.

```text
Error: stream-json input carried over 256M characters with no newline. Each stream-json message must be a single newline-terminated JSON line: either the producer is not newline-terminating its messages, or one message exceeded this budget.
```